# Comparison: Two Ways Gambit Robotics Uses Claude

Anthropic's case study "Gambit Robotics builds a real-time sous-chef with Claude" describes Claude in two roles at the company. Claude runs the product that home cooks use, and Claude Code helps the engineers write it. No model version is named for either role.

| | Claude in the device | Claude Code in development |
|---|---|---|
| Who works with it | Home cooks | Gambit's engineering team |
| Job | Real-time, step-by-step coaching through any recipe | Writing code |
| Setup | Camera, thermal sensors and voice combined in one kitchen device | Multiple context windows run in parallel for different tickets |
| Reported figure | ~97%+ successful recipe parses across the pipeline | 90% of Gambit's code written with Claude Code |

On the development side, most of Gambit's engineering involves complex, stateful logic, and the hardest part is keeping context straight across workstreams. The team runs its tickets in parallel and reviews what Claude Code produces with custom checks and tooling. Plan mode in Claude Code has been especially useful for re-establishing context when someone returns to a task. According to the case study, this cut ramp-up time and made it easier to ship features and fix bugs.

Speed appeared early: Gambit had a working prototype within days of first integrating Claude. Co-founder Nicole Maffeo said, "Claude made it possible to go from idea to working behavior remarkably fast," adding that this let the team test, adjust and validate assumptions almost immediately.